**Q: I tend to ramble and contradict myself in interviews. My understanding is that the law-student setup in claude-for-legal reviews my answers before saving them and then checks with me. Is that true?**

A: That's correct, and there are two separate steps. Before the practice profile is written, the law-student plugin's cold-start-interview skill tells Claude to re-read the captured answers and catch three kinds of problem: contradictions, drifted specifics, and gaps worth naming now. The profile is then written to `~/.claude/plugins/config/claude-for-legal/law-student/CLAUDE.md`. As the final step, the skill has Claude confirm the result with you by asking: "Here's what I captured — anything wrong?"